**Q: Sandbox is on in my TypeScript Agent SDK app, but I want `docker` commands to run outside it. Possible?**

Use `excludedCommands` in `SandboxSettings`, the object you pass as the `sandbox` option of `query()`. It is a `string[]` that defaults to `[]` and lists the commands that bypass sandbox restrictions:

```typescript
options: {
  sandbox: {
    enabled: true,
    excludedCommands: ["docker *"]
  }
}
```

Commands covered by an entry run unsandboxed automatically, without model involvement, so the model never has to ask to leave the sandbox for them. That differs from `allowUnsandboxedCommands`, which lets the model request unsandboxed execution by setting `dangerouslyDisableSandbox` in tool input and sends the request to the permissions system.